A developer at a language school grades practice essays with the Claude API, sending the same long rubric with each one. She already saves money by having that repeated text reused instead of reprocessed. A colleague suggests moving the grading to a slower, half-price queue, and she fears that she would have to give up one saving to get the other.

She can keep both. The reuse she relies on is prompt caching, and the queue is the Batch API on the Claude Platform, which processes a set of requests asynchronously within 24 hours and bills every token in them at 50% off. Prompt caching still applies to requests inside a batch, so the caching discount and the batch discount stack. She keeps caching the rubric and submits the essays with `client.messages.batches.create` in Anthropic's Python SDK. Grading fits because each batch request is single-shot, with no mid-batch tool loop.